# Test plan for a browser toolset dispatcher

A dispatcher receives Claude's `tool_use` blocks and sends each to the right handler. The cases below suit an application that handles calls for the browser use tool (`browser_toolset_20260801`) itself on the Messages API, and that also defines a custom tool named `screenshot`.

**Case 1: open a tab.** Send `new_tab` with no input. Expect a fresh tab that is now the active one.

**Case 2: take inventory.** Send `list_tabs`, again with no input, and expect the open tabs to be reported.

**Case 3: switch and close.** Send `switch_tab` and then `close_tab`, each carrying the required `tab_id`. The first activates the named tab and the second closes it.

**Case 4: result shape.** For each successful call in cases 1 to 3, assert that the result contains exactly one `browser_state` block, the block that lists the open tabs. Fail the test if a confirmation sentence or an image is attached.

**Case 5: name collision.** Sharing a name with a browser member is allowed for custom tools and for computer toolset members, so the name alone can't decide the route. Browser calls carry `toolset_name` set to `"browser"`:

```python
def is_browser_call(block: dict) -> bool:
    return block.get("toolset_name") == "browser"
```

Assert that a `screenshot` call with that value reaches the browser handler and that the custom `screenshot` call doesn't.

**Case 6: disabled member.** Send a call to `javascript_exec` while it's disabled. Disabling strips a member from the definition Claude receives, yet on any supported model it carries no guarantee that the name never appears in a call. Expect an error result.

**Case 7: request validity.** Assert that `tools` holds a single browser toolset entry and that no other entry is named `browser`.